One typo gives two different outcomes on the same laptop. A developer of a wine-cellar tracking app has `ant` 2.17.0, Anthropic's command-line tool for the Claude API, and runs this in two terminal windows, having misspelled `cellar`:

```sh
ANTHROPIC_PROFILE=celler ant models list
```

The first window reports an error. The second, where an API key is exported, doesn't stop on the bad name.

Both results follow the rule. `ANTHROPIC_PROFILE` names a profile, a saved login, and from `ant` 2.17.0 naming one that doesn't exist is an error, unless `ANTHROPIC_API_KEY` or `ANTHROPIC_AUTH_TOKEN` is set. Those two variables rank above `ANTHROPIC_PROFILE` in the credential order, so the second window used the key.

`ant profile list` shows the correct spelling, and `ant auth status` shows which credential source won in each window.